**Q: I have an API key in an environment variable and no memory of which organization it belongs to. Can the Claude API tell me?**

Yes. The beta Organization API of the Claude API has an endpoint for this, named Get Current Organization:

```
GET /v1/organizations/me
```

The call retrieves information about the organization associated with the API key that authenticated the request. The path ends in `me` and contains no organization ID, so the key that you send determines which organization is described. Make the request with the key in question, and the information you get back concerns that key's organization.